**Claude just sits waiting on my MCP tool call in VS Code and no task shows up. Could an environment variable be doing this?**

Yes. In the Claude Code VS Code extension and local desktop app sessions, a call that becomes an MCP task (a long job the MCP server runs itself) gets a row in `/tasks` or the **Background tasks** pane. If no row appears while Claude waits, or the tool fails, look for either of these:

- `CLAUDE_CODE_MCP_AUTO_BACKGROUND_MS` set to `0`
- `CLAUDE_CODE_DISABLE_MCP_TASK_BACKGROUND` set to `1`

Remove the variable, for example from `env` in `settings.json`, and then start a new session. Other causes are a Claude Code version earlier than v2.1.331 and being in the first session after an update.